Closing out a finished client project, Renata disconnected the agency's project Slack workspace from Claude. She wants to write "everything removed at 3 p.m." in her wrap-up notes.

That wording is too strong. When an action deletes Claude Tag data on Anthropic's side, deletion starts right away and completes in the background, so 3 p.m. marks the start. After data is deleted, copies can remain in routine backups for a limited period before they age out. The same backup caveat applies when sessions are deleted by **Retention period for Claude Tag sessions**, the Enterprise setting that removes inactive sessions.

Renata can accurately note that deletion began at 3 p.m., finishes in the background, and that backup copies may persist for a limited time. Messages and files in Slack itself are unaffected and must be deleted in Slack.